Four of the nine tools in one Claude marketplace plugin carry the word "zestimate," after Zestimate, the name Zillow gives its estimates. One has the plain name `get_zestimate`. Another adds the word rent, as `get_rent_zestimate`, and the last two add a suffix, as `get_zestimate_history` and `get_zestimate_info`. The plugin that contains this set is Zillow for Claude, which also searches U.S. homes and rentals.